Unpredictability can be useful when the goal is to explore possibilities or handle truly complex problems. Research, brainstorming and complex analysis need little control, which makes collaborative multi-agent systems viable, and there the unpredictability turns into "a feature, not a bug." Customer support, content creation and data analysis call for flexibility with oversight, so a hierarchical system is worth considering: specialist agents take on the complexity, and a supervisor agent can enforce business rules. Both recommendations come from Anthropic's guide "Building Effective AI Agents."